Design direction is the part of a deck prompt that tells Claude how the slides should look. It can set a tone for the audience, such as modern and approachable but still appropriate for hospital executives. It can request premium typography in place of default fonts and call for the company's brand colors. It can also ask Claude to size text conservatively so that nothing gets cut off, and to verify that no elements overlap.